A paralegal named Tomás put together a skill in Claude for his own work, and the other people at his firm would like to use it too. He has never worked with the version-control tools that programmers use, and he assumes that sharing it means learning them first.

He does not need to. Anthropic's claude.com changelog says that members can publish a skill or plugin they built to the organization's library "with no git required," git being that kind of version-control tool. Once Tomás publishes his skill to the library, everyone in the organization can find it and use it. The same holds for a plugin. Whether his publication goes ahead depends on the setting that the firm's owners chose in admin settings on claude.ai: Open, Requires review, or Off.